Step 1 of the `research-start` skill in Anthropic's legal-clinic plugin is framing the issue, and it demands a specific research question. "Eviction defenses" is too general. The skill's example of an acceptable question is "habitability defense to nonpayment eviction in [State], specifically whether a broken heater qualifies and whether the tenant had to give written notice." When a question is too broad, Claude is told to narrow it together with the student and take the separate questions one at a time.